**Q: If I add my own rule to `autoMode.allow` in Claude Code, do I lose the built-in rules?**

You keep them if you include `"$defaults"`. Claude Code 2.1.118, released April 23, 2026, let auto mode users put the string `"$defaults"` in a list so that custom rules are added alongside the built-in list instead of replacing it. Without that entry, your custom rules replace the built-in list.

It works in three settings:

- `autoMode.allow`
- `autoMode.soft_deny`
- `autoMode.environment`

Write `"$defaults"` exactly, with the dollar sign, in each of these settings where you want the built-in rules to stay in effect next to your own.